The typed exception classes in the Claude API TypeScript SDK (`@anthropic-ai/sdk`) are the supported way to tell one failure from another. When a call such as `client.messages.create` throws, test the caught value with `instanceof` against a class exported on `Anthropic`. Never inspect the text of the error message to decide what went wrong.

```typescript
import Anthropic from "@anthropic-ai/sdk";

function report(error: unknown) {
  if (error instanceof Anthropic.RateLimitError) {
    console.error("Rate limited - retry later");
  }
}
```